**Handover memo to the next owner of the eval runner**

You are inheriting the runner for our Claude app's hill-climb, the `/claude-api hillclimb` loop that scores the app on a fixed eval, changes it and scores it again. Three habits need to survive the handover.

First, let people see what a case used and made. Our flow takes product photos and returns SVG charts plus JSON summaries, and a reviewer must be able to look at the content, because a filename tells them too little. The same duty covers input PDFs, computer-use screenshots, generated HTML or plots, and any file the model writes, should the flow ever gain those.

Second, put each `attachments` list on the correct record. A photo is an input, so it sits on the case's `results.jsonl` row, and the full viewer (the report version that renders artifacts) shows it above the first user turn. A chart is an output, so it sits on the trace turn that produced it and appears below that turn. With our kinds, expect `image` and `svg` to be drawn inline and `json` or `text` to land in a `<pre>` element. All four have a Hide/Show toggle.

Third, protect the held-out cases. The analyzer, which reads transcripts and suggests the next change, will by design repair exactly the cases it reads. We split the prompt set for that reason, and the score we report comes only from cases whose transcripts it has never opened. The right split depends on the number of cases: use the lightest one that still yields a held-out number worth trusting.